The `anthropic` Rust crate, Anthropic's client library for the Claude API, follows SemVer as Cargo defines it. New fields, variants and methods do not count as breaking changes. Four things may change in a minor release: beta items, defaults, retry rules and the minimum Rust version. When they do, the changelog says so. This policy is stated in the CLAUDE.md of anthropics/anthropic-sdk-rust.